**We already have a DPA negotiation playbook. Can I hand it to the privacy-legal setup instead of retyping everything?**

You can. Before its structured questions on DPAs (data processing agreements), the cold-start-interview skill of the privacy-legal plugin in Anthropic's claude-for-legal repository asks whether you have an existing DPA template, a DPA negotiation playbook or a fallback-positions memo. Paste the contents or share a file path. The skill tells Claude to read it, extract the positions, confirm what it found with you, and skip the corresponding detailed questions.

Users with no such document say "no" and get the questions one at a time. If no DPA playbook was uploaded, the skill offers at the end of that part to write the captured positions up as a standalone, team-facing DPA playbook to circulate or hand to a new privacy hire.